Applying a Claude Tag bundle to one Slack channel means clicking **Add place**, picking that channel under **Where**, and clicking **Add**. Broader coverage uses switches instead: a workspace's row covers that workspace, and the **Slack** row covers all workspaces and channels. Whichever scope is chosen, **Save changes** comes last. All of these controls sit under **Where it applies** on the bundle's page, and they determine which channels can use the repositories the bundle holds.